**Moving web search and fetch settings from the Messages API to Managed Agents**

*Q: We've used the Messages API web search and web fetch server tools for a while, sending domain filters and `max_uses` on each request. Can we copy that config into Claude Managed Agents?*

Partly. The field names `allowed_domains` and `blocked_domains` carry over, but Managed Agents caps each list at 64 entries and allows no path on `web_fetch` domains. It has no `max_uses`, `citations` or `cache_control` on these tools, so drop them. Placement changes too: you set the configuration once on the agent instead of on every request.

```json
{
  "type": "agent_toolset_20260401",
  "configs": [
    { "type": "web_search", "name": "web_search", "enabled": true, "allowed_domains": ["docs.example.com", "arxiv.org"] },
    { "type": "web_fetch", "name": "web_fetch", "enabled": true, "blocked_domains": ["ads.example.com"] }
  ]
}
```